**Rollout checklist: opening a self-hosted Claude Managed Agents server to developers' terminals**

Use this list when your server already has an issuer entry, which is the block under `auth.issuers` in the settings file that describes your OpenID Connect (OIDC) identity provider. Terminal login lets developers use the `ant` CLI under their own identity. Four steps get you there. Items 1 and 2 belong to you as the administrator, and every developer repeats items 3 and 4.

**1. Application registered in the identity provider**
- [ ] The redirect URI is `http://127.0.0.1/callback`, unless the provider needs another one.
- [ ] If you registered another URI, developers know which `-listen` flag goes with it. They add that flag to their `cma-server-admin login` command.

**2. Application added to the issuer entry**
- [ ] `login_client_id` is present.
- [ ] `login_scopes` is present, for example `[openid, cma-server.access]`.
- [ ] With those scopes, the provider issues tokens whose `aud` claim is one of the values in the entry's `audiences`.
- [ ] The servers were restarted after the edit.

**3. Developer logged in**
- [ ] The developer ran `./cma-server-admin login https://cma.example.com`, with your server's URL, from the top of the extracted archive.
- [ ] Anyone who wants to see the remaining flags knows to add `-h` to the `login` command.

**4. `ant` CLI pointed at the server**
- [ ] `ANTHROPIC_BASE_URL` holds the URL that `login` used, in a terminal kept for this server where neither Claude Code nor `docker compose` runs.

An unfinished item 4 is the risky one, because `ant` can then send a request and its contents to `api.anthropic.com`.